# Two halves of one system: the 4Ds and the machine's properties

Working with AI involves a person and a machine, and Claude Academy has material on each. The 4D Framework, also called the AI Fluency Framework or the 4Ds, addresses the person and teaches them how to collaborate with AI. The course AI Capabilities and Limitations looks in the opposite direction and teaches how AI is able to work with that person.

Claude Academy presents the two as a single system. Human competencies sit on one side, described by the 4Ds. Machine properties sit on the other side, described by the course. The link between them is that the competencies are responses to the properties, so the course explains what the skills of the 4Ds are responding to.

The course names four core properties of generative AI:

1. Next Token Prediction
2. Knowledge
3. Working memory
4. Steerability

A student might wonder whether an account of AI's capabilities and limits goes out of date whenever a better model appears. AI Capabilities and Limitations answers this by separating a property from its boundaries. As models improve, the boundaries shift, but the four properties stay the same. That stability is the reason the course gives for calling its material durable: a learner who builds a mental model of the machine around Next Token Prediction, knowledge, working memory and steerability is building it around the parts that remain stable.